A translation agency's internal tool calls Claude Fable 5 through the Claude API, and the team now wants the same tool to run through several cloud providers. One developer proposes hard-coding a single model string for all of them.

That string is right everywhere except on Amazon Bedrock, where the model ID takes a prefix. A lookup table in Python keeps the IDs straight:

```python
FABLE_5_IDS = {
    "Claude API": "claude-fable-5",
    "Microsoft Foundry": "claude-fable-5",
    "Claude Platform on AWS": "claude-fable-5",
    "Google Cloud (Google managed)": "claude-fable-5",
    "Google Cloud (Anthropic managed)": "claude-fable-5",
    "Amazon Bedrock": "anthropic.claude-fable-5",
    "Amazon Bedrock (bedrock-runtime)": "global.anthropic.claude-fable-5",
}
```

Claude Platform on AWS uses the plain `claude-fable-5`, as do both versions of Claude Models on Google Cloud. Amazon Bedrock needs `anthropic.claude-fable-5`, and Amazon Bedrock (bedrock-runtime) needs `global.anthropic.claude-fable-5`.